After two acquisitions, a ticket-sales company has three services that call Claude, and each proves who it is differently. The seat-map assistant runs on bare-metal hosts with SPIRE, the refund-email writer is an Okta service application, and the event-listing tagger lives in a self-managed Kubernetes cluster. The platform lead assumed all three had to migrate to one identity system first.

Workload Identity Federation (WIF), which authenticates workloads to the Claude API with short-lived tokens from your own identity provider, supports each source as it stands:

- **Seat-map assistant:** SPIFFE JWT-SVIDs, the signed tokens that SPIRE issues. They must be OIDC-compatible and carry `iss` and `iat`.
- **Refund-email writer:** its Okta service application identity.
- **Event-listing tagger:** projected service account tokens from the self-managed cluster, with no SPIRE needed.

Each service keeps its existing identity and federates it to the Claude API.